**Q: A colleague told me every action in Anthropic's email-agent demo has to be safe to run twice, no exceptions. Is it really that strict?**

It is softer than that. The action-creator skill in the email-agent demo (claude-agent-sdk-demos repository) lists idempotency among its best practices, in these words: "Design handlers to be safely re-runnable when possible." Idempotency here means that running the same operation again is safe. The handler is the function that executes when a user clicks an action's button in the chat interface.

Your colleague is right that safe re-running is the design goal, and Claude is told to aim for it when writing action templates. The phrase "when possible" makes it a conditional recommendation and not an absolute requirement for every handler.